**Since Claude's thinking comes first, could I skip the loop and read `$message->content[1]` for the answer?**

Don't rely on an index. When a Claude model such as Claude Opus 5.6 thinks, `$message->content` in the Anthropic PHP SDK holds one or more thinking blocks ahead of the `TextBlock`, so the answer has no fixed position. Iterate and test each block's type before reading its properties:

```php
use Anthropic\Messages\ThinkingBlock;

foreach ($message->content as $block) {
    if ($block instanceof ThinkingBlock) {
        echo "Thinking:\n{$block->thinking}\n\n";
    } elseif ($block->type === 'text') {
        echo "Answer: {$block->text}\n";
    }
}
```

You could write the first condition as `$block->type === 'thinking'`, and it works too. The `instanceof` form has the advantage of narrowing the type for the static analyzer PHPStan.